Prompt caching on the Claude API lets a repeated part of a prompt, here a full document, be written to a cache and read back on later calls. In the run shown in the Claude Cookbook contextual retrieval guide (September 13, 2024), Claude generated context for 737 chunks from 9 codebases, and 61.83% of input tokens, about 2.27 million, were cache reads. The guide put that run's input cost at roughly $2.85, compared with roughly $9.20 uncached, which it reported as a 69% saving.